**StockPilot workshop: where files live**

The StockPilot workshop (Code with Claude 2026, anthropics/cwc-workshops) keeps eval transcripts in `evals/reports/<timestamp>/<agent>.json` and baseline numbers for slow tasks in `evals/baseline_starter.json`. Its 12 legacy tools are in `agents/sandbox_tools.py`, which is uploaded as `tools.py`, and the locally run before-agent has its own copy in `agents/before/tools.py`. The 5 skills are at `.claude/skills/*/SKILL.md`, and the helpers for Claude Managed Agents are in `agents/cma.py`.